`downloadWithRetry` is a JavaScript function in the Recording Download Pipeline guide of the partner-built Zoom plugin, kept in the anthropics/knowledge-work-plugins repository. It wraps `uploadToS3`, the helper that downloads a Zoom cloud recording file and uploads it to S3, in the Node.js `async-retry` package so that a failed download can be attempted again.

```javascript
const retry = require('async-retry');

async function downloadWithRetry(file, meetingUuid) {
  return await retry(
    async (bail, attemptNumber) => {
      console.log(`Attempt ${attemptNumber} for ${file.file_type}`);
      try {
        return await uploadToS3(file, meetingUuid);
      } catch (error) {
        // 404 and 401 handling omitted here
        throw error;  // Retry
      }
    }
    // retry options omitted here
  );
}
```